"Search, update, and prep deals without switching tabs" is the tagline of a plugin meant for people who want their deal data available inside Claude. The data comes from Affinity, and the plugin is the Affinity entry in the Claude marketplace, whose address is claude.com/marketplace/plugins/affinity.